# Worked example: one vulnerability, three Claude Opus partner offerings

Suppose a security team has just found a flaw in software it runs, and the vendor has no patch yet. Anthropic's May 21, 2026 article on its Claude Opus cybersecurity partners said that much of vulnerability exposure lives in the gap between finding and fixing, because triage, prioritization, patch testing, and cross-team handoffs all take time. Three offerings address that gap in different ways.

**Deciding how much the flaw matters.** Accenture's Cyber.AI is an agentic platform that connects assets, identities, threats, and controls into a single operational model. Claude Opus reasons across that model, and detection, prioritization, and remediation run as a continuous loop. Accenture validated the approach internally first, reporting that on its own global IT infrastructure security testing coverage rose from roughly 10% to over 80% across 1,600 applications and 500,000+ APIs, while scan turnaround fell from 3–5 days to under an hour. Those results underpin what Cyber.AI delivers to clients.

**Reducing risk while the patch is missing.** TrendAI Vision One uses Opus-assisted vulnerability research to help enterprises across 185 countries identify exposure and mitigate risk through virtual patching, which blocks exploitation without changing the flawed code. Validated findings also go to the TrendAI Zero Day Initiative for coordinated disclosure, helping protect at-risk systems up to 96 days before a vendor patch is available.

**Designing a countermeasure and remediating.** Deloitte's Continuous Threat Exposure Management (CTEM), built on Deloitte Ascend, handles discovery, validation, prioritization, and remediation as one workflow and includes countermeasure design when no patch exists. By Anthropic's account, Claude Opus's code reasoning and automated stability testing give teams the confidence to remediate in hours rather than days or weeks.